# How to roll out a custom desktop extension to an organization

This outline is for an organization owner who wants colleagues to use an internal knowledge base from Claude Desktop. The vehicle is a desktop extension, a package that runs a Model Context Protocol (MCP) server locally on each person's machine. Giving Claude access to internal documentation and knowledge bases is one of the uses enterprises build these extensions for.

1. **Build the extension.** Your team packages an MCP server that talks to the documentation system. You do not provision cloud infrastructure for the extension, because it runs on users' devices.
2. **Upload it.** Organization owners can upload custom extensions to their organization.
3. **Decide who can use what.** The desktop extension allowlist is the control that determines which desktop extensions your users have access to. Use it to make the new extension available.
4. **Have users install it.** Installation takes one click in Claude Desktop. Users manage no dependencies, since the built-in Node.js runtime is included.

The upload step and the allowlist are part of the fine-grained admin controls that let an organization deploy enterprise-grade MCP implementations through desktop extensions. Owners decide which extensions are on offer, including ones written in-house, and employees install from what the owner has allowed.